**The `input_transformations` array: a textbook passage**

When a Claude API request carries the beta header `thinking-binding-controls-2026-08-01` and goes to a model that supports thinking, the response includes an array named `input_transformations`, placed beside `usage`. It reports thinking blocks in the input that were dropped, or that were invalid but let through. If neither happened, the array is empty.

```json
{
  "input_transformations": [
    {
      "type": "thinking_dropped",
      "path": "messages.1.content.0",
      "reason": "prefix_binding_mismatch"
    }
  ]
}
```

An entry has three fields. The `path` always points to the block where you placed it in the request, in contrast to the position given in the 400 error "The block is bound to a different conversation". The `type` and `reason` together give the meaning.

The reason `prefix_binding_mismatch` says that the content preceding the block differs from what the block recorded, and the developer has to fix it. It comes with one of two types. Under `thinking_dropped`, the block was removed. Under `thinking_mismatch_allowed`, Claude read the block unchanged and it is billed; that type shows up only on some models, and only where `thinking.block_binding.prefix_mismatch_behavior` is unset.

Two other reasons accompany `thinking_dropped` and need no repair. With `model_binding_mismatch`, the current model is unable to read blocks from the model that produced this one, and you continue sending the whole conversation. With `organization_binding_mismatch`, the block came from another account, so the API dropped it. An entry with an unfamiliar `type` or `reason` should be ignored.

Streaming responses deliver the array inside the `message` of the `message_start` event. If a fallback happens mid-stream, the array in the final `message_delta` event is the one that counts.